**Seeing tool inputs and token usage while connected to a session**

*I'm debugging a Claude Managed Agents session through `ant beta:sessions connect`. I need the actual tool inputs and results, and I need the screen to hold still while I read older output.*

Press Ctrl+O in the terminal view to toggle detail on or off. Detail covers tool inputs and results, token usage, and status events. To have it showing from the start, pass `--verbose` or its short form `-v`:

```bash
ant beta:sessions connect sesn_011CZkZAtmR3yMPDzynEDxu7 --verbose
```

Page Up and Page Down move through the transcript. Once you scroll up, the view pauses following the live output, and pressing End resumes it. The command requires ant CLI 1.32.0 or later.